The Justworks Official MCP Server, which connects a Justworks account to Claude, has five tools for deductions. Tools are the named operations that the server offers to Claude, and these five are:

```
create_deductions
update_deductions
cancel_deductions
list_deductions
list_deduction_types
```

Three of the names begin with create, update or cancel, and the other two begin with list. The server's Claude marketplace listing includes deduction information among the data it gives HR admins.